A blind backend engineer uses Claude Code in screen reader mode. After an update she notices that output arrives differently: the brief stop at the beginning of each fresh line is gone, and she preferred having it.

The difference comes from Claude Code 2.1.287. That release changed screen reader mode to write new or changed lines without first pausing with the cursor at the start of the line. The earlier behavior is still available through an environment variable, which she can set to bring the pause back:

```
CLAUDE_AX_PREPARK_MS=50
```

Without the variable, screen reader mode in 2.1.287 writes new and changed lines with no such pause. With `CLAUDE_AX_PREPARK_MS=50` set, the pause at the start of the line is restored.